**Subagents as a Claude API cost lever**

A subagent takes over one self-contained step of a workflow so that the step's bulky intermediate output stays out of the main model's context. It can optionally run on a cheaper model. The exception is a step whose intermediates the deciding model needs in order to judge well; delegating in that case removes context the decision depends on.